**Q: I have a mod that calls a built-in GitHub write tool directly, and Claude Desktop refuses it. I figured switching to Auto mode would let it through, but no luck.**

Auto mode doesn't lift this restriction. In Claude Desktop on third-party (3P) deployments, the app refuses a mod's own calls to the write tools of built-in servers, the MCP servers bundled inside the app, and it does so in Auto mode too. The exception is a tool that `toolPolicy` allows. `toolPolicy` is the per-tool approval setting on the server's `managedMcpServers` entry, which is part of the managed configuration, so your administrator has to allow the tool there before the mod's call can go ahead.